**Halving long silences in coding tasks**

About half as many coding tasks contained a long silent stretch once the agent was nudged to speak, and the cost didn't move by a measurable amount. Anthropic obtained that result in its testing on Claude Opus 5.5. The nudge responsible is a system message that asks Claude to say briefly what it is doing, appended after several silent tool-calling steps and in force only until the next user message. The Claude API calls this a turn-scoped system message, and it is a beta feature.